**Q: My tool kicks off a long job. Can I give Claude a partial result now and send the rest later, or does each tool call get exactly one result?**

The Claude API's beta Messages endpoint lets you keep a call open. Set `status: "running"` on the `tool_result` block, and later `user` messages can send more results for that same call.

```json
{
  "type": "tool_result",
  "tool_use_id": "call_005",
  "status": "running",
  "content": "Job started, 10% done"
}
```

Three conditions apply. The call has to be to a custom tool that your request defines. The model must have made the call directly, so a call issued from code execution doesn't qualify. The request must also declare the `wait_20261101` tool. To end the call, send a result with `status` set to `completed` or `failed`.